**Q: Were the February 2026 Claude Code desktop features released to everyone right away?**

Yes. In its announcement on February 20, 2026, Anthropic said the updates were "available now to all users." That covered the preview of running apps, the "Review code" button for local diffs, pull request monitoring for GitHub-hosted code with auto-fix and auto-merge, and session handoff between the CLI, the desktop app, the web and mobile. To get started, Anthropic told users to update Claude Code on desktop or to download it, and pointed them to the documentation to learn more.